A freelance developer inherits a prototype whose notes say it should schedule calls with `create_meeting` and look up the user with `get_user_profile`. Before rebuilding it on the Zoom plugin from the anthropics/knowledge-work-plugins repository, he checks whether those names exist.

The plugin's tool reference reports a probe of the main Zoom MCP server in which older inferred tool names were not exposed. Among them were `list_meetings`, `get_meeting`, `create_meeting`, `get_user_profile`, `list_available_tools` and `get_tool_details`. The server offered `get_meeting_assets`, `search_meetings`, `get_recording_resource` and `recordings_list`.

The absence describes that one probe. To see the current state, he calls the MCP protocol's `tools/list`, which the reference names as the authority on the tool list and schemas.